Hana took over an internal tooling project from a colleague who left. One skill in her team's Claude API account had been revised many times, and the only record of those revisions was a half-maintained spreadsheet. She wanted the real history from the service itself.

The Claude API has an endpoint for this, List Skill Versions. It is a GET request to `/v1/skills/{skill_id}/versions`, and it returns the versions belonging to a single skill, the one whose identifier appears in the path. Hana puts the skill's ID into a shell variable and calls it:

```bash
curl https://api.anthropic.com/v1/skills/$SKILL_ID/versions \
    -H 'anthropic-version: 2026-10-21' \
    -H "Authorization: Bearer $ANTHROPIC_API_KEY"
```

The versions arrive in the response's `data` array. Since each call covers one skill, she repeats the request with a different ID for every other skill she wants to inspect.